Half of Tomás's support tickets say the Approve button on the sign-in page does nothing, and all of them come from Chrome users. Colleagues on Safari and Firefox get through on the same page. Chrome reports "Refused to send form data … violates … Content Security Policy directive: form-action".

The page is served by Claude apps gateway. `form-action` is a Content Security Policy rule that limits where a form may be sent, and Chrome enforces it against the entire redirect chain. Tomás's identity provider redirects onward to a second host that isn't allowlisted, so Chrome blocks the submission.

To find the culprit, he opens Chrome DevTools → Console on the Approve page and reads which origin was blocked. He then adds that origin to `oidc.form_action_origins` in `gateway.yaml`, along with every other additional origin in the redirect chain.